An operations analyst wrote a quick script to count her team's Claude sessions. It loops over the parsed response as if it were a list, and instead of sessions it prints field names.

The cause is the response shape. A successful call to the Claude Compliance API's List local sessions endpoint, `GET /v1/compliance/apps/sessions/local`, returns HTTP 200 with a JSON object, and the sessions sit inside that object's `data` field as an array. Shortened to two fields per session, the body looks like this:

```json
{
  "data": [
    {
      "type": "compliance_local_session",
      "id": "clls_eyJ2IjoxLCJvIjoiOWEx…"
    }
  ]
}
```

Her loop should check for status 200 and then iterate over `data`. That array is a single page of results, ordered by `created_at` descending. To count everything, she passes each response's `next_page` cursor as the `page` query parameter until `next_page` is null.